**Questions and Answers: Adopting the Supabase Plugin for Claude Code**

*Is this the official plugin?*
Yes. The Supabase entry in the Claude plugin marketplace is described there as the official Supabase plugin for Claude Code.

*What comes in the package?*
It includes bundled Supabase skills along with MCP (Model Context Protocol) access. Together these address project management, database work, auth, storage, and best practices for Postgres.

*What has to happen before the first request?*
The user connects their Supabase account. After that, requests are written as natural-language prompts.

*What does a request look like?*
The marketplace listing offers examples. Someone who wants an overview of their account can type "List all my Supabase projects". A developer who needs data can ask, "Run a SQL query to get all users created this month", and one who is changing a table can write, "Create a new migration to add an email column to the users table". The remaining two examples are "Generate TypeScript types for my database schema" and "Show me the logs for my Edge Functions".

*Does the plugin support database branching?*
It does, for development workflows, but with a caveat: the plugin's listing calls database branching experimental. None of the five example prompts in the listing involves branching.